The cost dashboard for a crossword-helper app records spending only when a request to condense a chat actually returns a summary. The developer reasons that an empty response must be free, and his totals keep coming out low.

Those calls cost money too. With on-demand compaction, the beta Claude API feature enabled by the `compact-2026-09-04` header, a summarization call that produces no summary is still billed, and it is reported in `usage.iterations`. When no call could be made, the entry there shows zero usage. The dashboard should therefore sum across `usage.iterations` for every compaction response, whether `content` holds a block or is empty.

The response's `stop_reason` is worth logging beside the usage. It is the reason the summarization call itself ended with, for example `"max_tokens"` or `"tool_use"`, so it explains what happened on each billed attempt that came back empty.